`threads-audience-demographics` is the audience skill in Threads Insights - Automations.app, a Claude marketplace plugin from Automations.app. It interprets audience locations or demographic breakdowns for Threads, working with the aggregate figures that are available. According to the plugin's listing, the skill does this interpretation without exposing individual data. It is one of six skills in the plugin.